**Most of our nastiest bugs sit at the boundary between two services in separate repos. Can Claude Security see those?**

It is built to look for them, provided the repositories share a project. In Claude Security, Anthropic's vulnerability-scanning product, a project is where a team connects its repositories, and one project can hold multiple repositories. That arrangement lets Claude catch issues that live between services. Anthropic's example, from its October 21, 2026 announcement, is a backend that trusts input a client was supposed to validate. Putting the client repository and the backend repository in the same project is what allows Claude to look across both for that kind of flaw.